**Searching the wrong log for a schema error**

A bike-share operator runs its repair-dispatch agents on self-hosted Claude Managed Agents. After an upgrade attempt, a developer scrolls through the server output looking for a database table change that went wrong and finds no mention of it.

The developer is reading the wrong record. Self-hosted Claude Managed Agents keeps two logs, split by time. The migration log covers the database schema change, which runs before the servers start. The server log covers whatever happens once that step is over. A schema problem therefore belongs in the migration log, and trouble that appears later belongs in the server log.

On Kubernetes, the migration log comes from the migration's Job and the server log from the servers labeled `anthropic.com/role=server`. On Docker Compose, `docker compose logs migrate cma-server` prints both.